**`claude agents`, `--cwd`, and `--json`**

`claude agents` opens agent view, the Claude Code screen (in research preview) that shows your background sessions. Adding `--cwd <path>` opens the view scoped to sessions started under that path. Adding `--json` changes the output: the command prints sessions as a JSON array and then exits.

```bash
claude agents
claude agents --cwd <path>
claude agents --json
```